When customers type in their own server URLs under a URL pattern, a Claude connector listing loses one authentication choice, because that choice is bound to exact server URLs. The listing's label doesn't affect eligibility: **Community** and **Verified** listings can both use it, provided they don't rely on a URL pattern. The choice in question is having Anthropic hold the developer's OAuth client, known as Anthropic-held client credentials or `oauth_anthropic_creds`.